**Avoiding a hand-written Entra request on AKS**

A workload on Azure Kubernetes Service (AKS) that already depends on the Azure Identity client library need not code the call to Microsoft Entra's token endpoint when federating to the Claude API. That library picks up the environment variables `AZURE_TENANT_ID`, `AZURE_CLIENT_ID` and `AZURE_FEDERATED_TOKEN_FILE` and handles the exchange with Entra. The resulting token feeds the Anthropic Python SDK's `identity_token_provider`, or its counterpart in another SDK language. The credential to use is `DefaultAzureCredential`, with `api://<APP_ID>/.default` as the scope and `<APP_ID>` standing for the audience app registration's client ID.